The auto-paginating iterator for Claude Managed Agents (beta) lists exists in every Anthropic SDK, follows `next_page` (the response's cursor for the following page) and only moves forward. How it's reached varies by language. Python and TypeScript paginate when the list result is iterated directly, as in this Python loop:

```python
for environment in client.beta.environments.list():
    print(environment)
```

The other SDKs put the iterator behind a separate method. In those languages, iterating the plain list result returns one page.